**My validator rejects any PDF over 128 MB before calling Claude. Is that check enough?**

Not quite, because it measures the wrong thing. The 128 MB maximum applies to the whole request payload, so any other content sent alongside the PDF counts toward it, additional PDFs included. Check the size of the request rather than the size of one file.

The number is also specific to the first-party Claude API. Request size limits vary by platform, so look up the right value if you call Claude somewhere else.

For large PDFs, consider uploading the file with the Files API and referencing it by its `file_id`, where your platform supports that. The request payload then stays small.